**If I swap Claude Opus 4.7 for Claude Opus 5.6, which spec lines stay put and which move?**

Two stay put: both models have a 1M-token context window and a 128K-token maximum output on the synchronous Messages API. Four move:

- **Price (input / output per million tokens):** $5 / $25 on Claude Opus 4.7, $4 / $20 on Claude Opus 5.6.
- **Thinking:** both use adaptive thinking, where the model decides how much to think, but on Claude Opus 5.6 it is always on.
- **Default effort on the Claude API:** `high` on Claude Opus 4.7, `medium` on Claude Opus 5.6.
- **Reliable knowledge cutoff:** January 2026 versus October 2026.

Claude Opus 4.7 is a legacy model, and Claude Opus 5.6 is its recommended migration target.